`CLAUDE_CODE_DISABLE_DEFERRED_TOOL_RESUME` is a variable that version 0.3.328 of the Claude Agent SDK for TypeScript added. When it is set, `resume` and `continue` do not run a tool call that a hook deferred. It has to be passed through the SDK's `env` option, because settings can't set it.